Error handling in the sample REST API prompt from Anthropic's guide "Scaling agentic coding across your organization" comes down to four requests made to Claude Code. Every endpoint should share a consistent error response format. Responses should use appropriate HTTP status codes, listed as 200, 201, 400, 401, 403, 404, 409 and 500. Error messages should be detailed in development and generic in production. Request validation errors should carry field-specific messages.